# Implementing `close_tab`: one success shape, one failure shape

`close_tab` is one of four tab management members of the Claude API's browser use tool (`browser_toolset_20260801`), alongside `new_tab`, `switch_tab`, and `list_tabs`. Success and failure take opposite shapes for all four. A success contains exactly one `browser_state` block, the structured report of open tabs, with no text or image, because the API writes the wording. A failure contains ordinary error text and `is_error: true`, and never the block.

In this Python handler, `browser` is the application's own automation wrapper.

```python
import unicodedata

def valid_tab_id(value):
    return 0 < len(value) <= 4096 and not any(
        unicodedata.category(c) == "Cc" or c in "\u2028\u2029" for c in value
    )

def handle_close_tab(call, browser):
    result = {
        "type": "tool_result",
        "tool_use_id": call["id"],
        "toolset_name": "browser",
    }
    tab_id = call["input"].get("tab_id", "")
    if not valid_tab_id(tab_id) or not browser.has_tab(tab_id):
        result["is_error"] = True
        result["content"] = [{"type": "text", "text": "Invalid or unknown tab_id."}]
        return result
    browser.close(tab_id)
    result["content"] = [{"type": "browser_state", "tabs": browser.inventory()}]
    return result
```

Validation comes first because the API renders Claude's `tab_id` into the result text, as in `Closed tab tab-2`. The input is therefore held to the block's own limits: non-empty, 4,096 characters at most, and no control characters or Unicode line or paragraph separators. A call that breaks them is answered with an error result. `switch_tab` needs the same check.

`browser.inventory()` must return every tab still open, since `tabs` is a full snapshot and not a delta. Closing the last tab leaves an empty list, which is valid. If any tab remains, exactly one entry has `"active": true`, including after the active tab itself was closed.

The block belongs only on results for browser member calls, at most once per `tool_result`. A result with no tab state to report omits the block.